A founder of a language-learning app has an investor call on Thursday. She expects questions about how much money came in, how much was handed back, how many subscribers left, and where the spending went. She wonders whether one tool can answer such a mixed list.

The Windsor.ai for Finance plugin for Claude names these topics in its marketplace listing. With it, users can ask Claude about revenue, refunds, fees, payouts, MRR (monthly recurring revenue) and churn, unpaid and overdue invoices, and expenses by category. Her list maps onto it directly: money in is revenue, money handed back is refunds, lost subscribers fall under churn, and spending is expenses by category.

The reporting goes through Windsor.ai and covers Stripe, QuickBooks, PayPal, Xero, Chargebee and Braintree, so she puts her questions to Claude about whichever of those she uses.